**What does `billing_group_ignored: true` mean?**

On a Claude apps gateway `spend.metered` event, it means the request named a group that your identity provider (IdP) didn't send for that developer, so the cost was logged without a `billing_group`. The name comes from the developer's `attributionProject` setting in Claude Code. Compare that value with the groups the gateway last saw for them, which the admin API returns in a `groups` array on each row from this endpoint:

```
GET /v1/organizations/spend_limits/effective
```

Filter to the developer with `user_ids[]`, passing their OIDC `sub`. A fronting proxy or load balancer captures that parameter in its access logs. The setting has to match the IdP's spelling, letter case included, and it must be the group's Object ID if Microsoft Entra ID sends Object IDs.